A JWT library is asking the developer of a local job board for two inputs, keys and allowed algorithms, before it will verify the token from a Claude login. He considers copying in every algorithm that Anthropic's discovery document lists.

For Sign in with Claude (a Beta Service), that list is too wide. The ID token is a JWT, a set of claims about the user that Anthropic signs, and the two inputs should be set as follows:

- **Keys:** use Anthropic's public keys, found at the `jwks_uri` in the discovery document.
- **Algorithm:** allow only the one that the app uses. That's ES256, unless the app was switched to RS256.

An app that was never switched allows ES256 and nothing else. A good signature is the first requirement, and the `iss`, `aud`, `exp` and `nonce` claims still have to be checked afterward.